**Where `CMA_SERVER__API_KEY` is stored**

`CMA_SERVER__API_KEY` holds the server API key of self-hosted Claude Managed Agents. Create a fresh value with this command:

```bash
openssl rand -hex 32
```

Kubernetes deployments keep the variable in the `cma-server-keys` Secret, or in `cma-onprem-server` if the objects still have the earlier names. Edit nothing else in that Secret, since your encryption key is stored there too. Docker Compose deployments read it from `.env`. When you replace the sample key for an upgrade, write the new value into the old release's `.env` and the new release's `.env`.